**Q: I'm writing an MCP host. If a server annotates a tool as read-only, that guarantees it's safe to run without a confirmation prompt, correct?**

Not quite, because Model Context Protocol (MCP) tool annotations are hints, not guarantees. A host, meaning the application that servers connect to, such as Claude for Desktop, should rely on them only for servers it trusts. Annotations can tell the host that a tool only reads data and that the data comes from an outside service. With that information a host can, for example, run the tool without asking the user to confirm each call. The weather server in the TypeScript MCP tutorial (SDK 2.0.0 or higher) sends such hints, including `readOnlyHint: true` and `openWorldHint: true`. When those same values come from a server you don't trust, your host should not base the decision to skip confirmation on them.